**I got to the decision tree and adversity steps of the Bio-Research problem-selection workflow and something feels off. I can't find real branch points, and every failure I imagine kills the project. Where do I go from here?**

Those are the two red flags that the Meta-Framework of the Bio-Research plugin's scientific-problem-selection skill lists for Skills 5-6, decision tree and adversity planning, and they point to different places. Having no clear decision points means returning to Skill 4, Parameter Strategy, because the project needs more flexibility. Finding that every failure mode is existential means returning to Skill 2, risk assessment, because the project is too risky.